At a regional theater, the evening performance has been pushed back after a lighting fault, and an earlier Telegram post gave the wrong start time. Jonas, the box office manager, must fix the error and explain the delay while the crew still does not know when repairs will finish.

Telegram Posts Skills - Automations.app, a plugin on the Claude marketplace, includes a skill for such moments: `telegram-correction-status-update`. It prepares correction, delay, cancellation, incident update or clarification posts for a Telegram channel or group. Jonas needs a correction and a delay notice, and both are covered. The posts are prepared with four things: accurate chronology, uncertainty, clear action and evidence. In his case that means the order in which events happened, the fact that the repair time is not yet known, what ticket holders should do, and what supports each statement.